A `credentials` block with `supplier: azure` makes a self-hosted Claude Managed Agents server present Microsoft Entra ID tokens to a model gateway that checks them against the gateway's own app registration:

```yaml
inference:
  credentials:
    supplier: azure
    azure: { scope: "api://11111111-2222-3333-4444-555555555555/.default" }
```

Build `scope` from that registration's application ID URI, or its application ID, with `/.default` appended. Never name a different resource there. A token for another resource would allow the gateway's operator to act as the server at that resource.